**What a `page` cursor encodes on `GET /v1/sessions`**

A `page` cursor is the opaque value, taken from `next_page` or `prev_page`, that selects a page when listing Claude Managed Agents (beta) sessions. It encodes the `order` (the sort direction, `asc` or `desc`) of the request that produced it. Reusing the cursor with a different `order` therefore returns a 400 error. So does changing a `created_at` filter in a way that excludes the cursor's position. All other query parameters, `limit` and the remaining filters among them, may differ from one paginated request to the next.